**I'm new to this. One checkpoint from our Claude Access Transparency log didn't pass the signature check. Can I log a warning and move on?**

No, count it as a verification failure and report it. A checkpoint is the short signed statement that commits to every entry in your organization's Access Transparency log, a beta feature that you read through the Compliance API. A valid signature from a key in Anthropic's published fingerprints table is what proves the checkpoint came from Anthropic's transparency log service. When the check fails, you do not have that proof. Send the report to your Anthropic account representative or to Anthropic support at https://support.claude.com.